**Add plugins** on the **Plugins** card is used to update plugins in Claude for Government as well as to add them. An administrator goes to **Settings > Config**, opens the **Plugins** card, clicks **Add plugins**, and uploads the archive of the new version. Members who already have the plugin receive that version automatically. Until such an upload happens, the plugin stays at whichever version was last uploaded.